# The Five Parts of the `/competitive-analysis` Framework, Side by Side

The research-agent demo in Anthropic's anthropics/claude-agent-sdk-demos repository has a slash command, `/competitive-analysis`, that analyzes a company or product through a five-part framework. The table sets out what the command asks the agent to cover in each part.

| No. | Part | Topics listed |
|---|---|---|
| 1 | Company/Product Overview | What the company does and its core value proposition; target market and customer segments; company size, funding and key milestones |
| 2 | Product/Service Analysis | Key features and capabilities; technology stack (if relevant); pricing strategy and tiers; user experience and reviews |
| 3 | Market Position | Market share estimates; key competitors; competitive advantages (moats); weaknesses and vulnerabilities |
| 4 | Recent Developments | Product launches (last 12 months); partnerships and acquisitions; leadership changes; funding rounds |
| 5 | Strategic Direction | Publicly stated roadmap; analyst predictions; growth trajectory |

Parts 1 and 5 each list three topics, while parts 2, 3 and 4 list four. Some topics carry a qualifier. The technology stack in part 2 is covered only if it is relevant, product launches in part 4 are limited to the last 12 months, market share in part 3 is given as estimates, and the roadmap in part 5 is the one the company has stated publicly.

Funding appears twice. The overview lists it alongside company size and key milestones, and Recent Developments lists funding rounds next to partnerships, acquisitions and leadership changes. Part 3 is where rivals enter by name as key competitors, and it pairs the subject's advantages, which it also calls moats, with its weak points.